The substitution-versus-addition rule tells a developer when a cheaper model lowers the cost of a Claude-powered app. Substitution means the cheap model does the work in place of the strong model, and that is how cheap tokens pay. Addition means a cheap helper runs alongside a strong lead model, and cheap tokens never pay that way. The rule reflects measurements on representative benchmark evals, so confirm it on the app's own eval during the cost-reduction search.